Turning on a server tool like web search in the middle of a conversation calls for passing its raw definition, unmodified, to the model. In Anthropic's Go SDK the tool runner does that with `AddToolParams`, under the `inline-tools-2026-09-15` beta that the caller must include:

```go
if wantsWebSearch(message) {
	runner.AddToolParams(anthropic.BetaToolUnionParam{
		OfWebSearchTool20250305: &anthropic.BetaWebSearchTool20250305Param{MaxUses: anthropic.Int(3)},
	})
}
```

Client tools that the runner should execute belong in `AddTools`. If one arrives through `AddToolParams`, calls to it come back "not found", just as for an unknown tool, and an existing runner tool sharing its name is no longer run from that moment.